**An injected `tool_result`: replace, delete, review**

A `tool_result` block carrying injected instructions is neutralized in place on the Claude API. Its `tool_use` needs a result, so the block stays and only the content becomes a short note:

```json
{ "type": "tool_result", "tool_use_id": "toolu_01", "content": "Removed." }
```

On models with preserved thinking, also delete the `thinking` and `redacted_thinking` blocks that come after it. Finally, review the tool calls made since that result and undo what needs undoing, because later turns might already have acted on the injection.